`references/output.md` holds content rules that apply in full to `lesson.json`, the lesson content file of Anthropic's `k12-lesson-plan-creation` skill. Its brevity rules are hard requirements for every text field. The skill also tells Claude to keep the writing in `lesson.json` tight and to use no emoji in JSON content; what a canvas page adds around that content is left to the canvas.